**Cache diagnostics: release status on the Claude API**

Cache diagnostics is a Claude API feature that shows why a prompt cache missed, and Anthropic has announced that it is now out of beta. The announcement appeared in the Claude changelog on claude.com under the title "Cache diagnostics is now out of beta." The entry is filed under the Engineering department and the API account type. The feature compares consecutive requests and finds where the prompt prefix, meaning the opening portion of the prompt, diverged between them.